**A manager left a comment on my plan in Claude Docs asking for a change. How do I get Claude to make it?**

Reply to that comment with **Send to Claude** checked. Claude can then make the edit in the doc itself.

Claude Docs is where you share and edit a document with your team directly in Claude. People you've added through **Share** with edit access can either change the text themselves or leave a comment. Suppose a hiring manager comments that a meeting in a new hire's first-week plan belongs on a different day. You reply to the comment describing the change, check **Send to Claude**, and Claude can update the plan.